**I was reading the support-desk as-tool run in anthropics/single-agent-loop-kit. I assume turning diagnostics into a tool was the top item on the worklist, since it was done first?**

No, it was item 4 of the worklist. It came first because the person directing the run chose it. Claude Code did the work from the runbook prompt, and the person asked for this single change: calling the `diagnostics` subagent as a tool, `diagnose_device`. The change was made on the branch `as-tool-diagnostics` at commit 52251d4 and was compared with the `baseline` variant at commit 0610370.